# The LSP tool in Claude Code

Among Claude Code's built-in tools, `LSP` is the one that connects Claude to a running language server, a background program that analyzes code in a particular language. It works in two ways.

The first is automatic. Whenever Claude finishes editing a file, the tool reports type errors and warnings, which lets Claude correct a mistake without running a separate build step to discover it.

The second is on demand. Claude calls the tool directly to move around a codebase, and seven operations are available:

1. Jumping to where a symbol is defined
2. Finding every reference to a symbol
3. Reading the type information at a given position
4. Listing the symbols a file contains
5. Looking up a symbol by name across the whole workspace
6. Finding the implementations of an interface
7. Tracing call hierarchies

## What activation takes

The tool stays inactive until you install a code intelligence plugin for your language. Setup is split between the plugin and you: Claude Code reads the language server's configuration from the plugin, while installing the server binary is your job.

Cloud sessions are an exception. Claude Code doesn't start plugin language servers in them, so the LSP tool remains inactive in a cloud session.

## When the server won't start

If Claude Code can't start the language server responsible for a file, every LSP call on that file comes back as an error result.